**A build-only dependency lands on every laptop**

Sara works on firmware. Her repository holds a Claude Code plugin at its top level and a very large compiler toolchain as a git submodule that only the build uses. Teammates who register the repository as a plugin marketplace, a catalog defined by `.claude-plugin/marketplace.json`, end up fetching the toolchain too.

The cause is the plugin's position. For a plugin at the marketplace root, Claude Code v2.1.295 or later fetches every submodule in the repository as soon as one of the plugin's files refers to a path inside any of them. Her plugin refers to one small submodule, which brings in all of them.

She moves the plugin into a subdirectory, puts the small submodule inside that directory, leaves the toolchain outside, and updates the entry:

```json
{ "name": "firmware-helper", "source": "./plugins/firmware-helper" }
```